**Designing a recursive fan-out**

A plan in which each worker agent launches its own batch of workers through a new workflow doesn't fit Claude Managed Agents (beta). Workflows are programs that an agent writes to run many agents, and an agent already working in one of a run's threads can't begin another run. A plan that needs several runs has to have each one started by the only agent permitted to do it, the one on the session's primary thread.